**`stream.getVideoMaxQuality()` in the Zoom Video SDK for Web**

`stream.getVideoMaxQuality()` returns the maximum video quality in the Zoom Video SDK for Web as a number. The values are 0 for 90P, 1 for 180P, 2 for 360P, 3 for 720P and 4 for 1080P. The Zoom plugin's video-sdk/web skill, in Anthropic's knowledge-work-plugins repository, shows the call among its checks of HD capability, made on the media stream object.

```javascript
const stream = client.getMediaStream();
const maxQuality = stream.getVideoMaxQuality();
// 0=90P, 1=180P, 2=360P, 3=720P, 4=1080P
```